**Q: Example REVIEW.md for Claude PR review?**

`REVIEW.md` is the review policy at the repo root that Claude applies to pull requests. This example has four sections:

```markdown
# Review instructions
## Passes
Run three passes and tag each finding with its pass:
- Bugs: logic errors, broken edge cases, subtle regressions
- Security: injection risks, authentication gaps, PII in logs
- Compliance: the change matches spec.md, plan.md and our design principles
## What Important means here
Reserve Important for findings that would break behavior, leak data
or breach a policy. Style and naming are nits.
## Cap the nits
Report at most five nits per review; summarize the rest as a count.
## Do not report
Generated files under src/gen/ and anything CI already enforces.
```

The first section names the three passes and has each finding tagged with one. The second draws the severity line, the third limits minor findings to five per review, and the last lists exclusions. Here `spec.md` is the spec and `plan.md` is the implementation plan.